**Pre-mortem: four repository cleanups that would break an EFS bucket**

Before tidying the Terraform that manages our Enterprise Frontier Safeguards (EFS) bucket on Amazon S3, we listed how each proposed task could go wrong.

**Deleting the KMS key block to shorten the file.** The key, the bucket, its settings and its policy carry `prevent_destroy`, which makes Terraform refuse any plan that deletes or replaces them. The guard lasts only while the block is in the file, so the next apply after a removal destroys that resource. Running `terraform state rm` on each resource first keeps it while ending Terraform's management of it.

**Dropping the current file into the directory of an older setup.** If the role names in that directory's outputs lack the 20-character digest, as `anthropic-efs-ingest` does, the apply deletes those roles and Anthropic loses access. We leave such roles alone and contact Anthropic.

**Changing an ID variable.** The digest is derived like this:

```hcl
role_digest = substr(sha256("${local.external_id}/${var.bucket_name}"), 0, 20)
```

The external ID is `anthropic-efs:<organization_id>`, with `:<user_profile_id>` appended when the bucket serves one customer. A new value for either ID stops the apply with an explanation. Forcing it replaces the roles, which cuts Anthropic off once "Test setup" in the Claude Console has passed.

**Renaming the role that runs Terraform to `anthropic-efs-deployer`.** The bucket policy would refuse it. Only pathless roles in this account whose names carry the digest are exempt, so our roles keep `anthropic-efs-` out of both name and path.

Editing the bucket policy to admit that role is also ruled out. The bucket configuration, bucket policy, key policy, roles and role policies stay unedited after the apply, except for setting `review_expiry_days`.